One resume may not be enough, so Messages API code that uses the beta advisor tool should loop. Each resend makes the API execute the waiting call to the advisor model and carry the executor model's turn forward, yet the fresh response may stop with `stop_reason: "pause_turn"` once more and need the identical treatment. Requests that enable the beta Resumable Messages feature have an extra requirement: a continuation can be rejected with a 400 error when it lacks the resumption token.